# How to verify Linked billing with a test customer

Linked billing (beta, Claude API) lets a Claude Platform OAuth app bill requests to a customer's Claude organization. You first try it on a test customer, which is a second organization of your own. All of the checks below happen in the Claude Console.

**1. Confirm the link.** Open your User profiles page and find the profile that you created for the customer. It should read **Linked**. If you see no such status, check your role, because only Admin members are shown it. Next, open your app's **Overview** tab. The customer should appear under **Linked customers**, next to the connection ID that your back end stored after the code exchange.

**2. Send a request billed to the customer.** The reply can't serve as proof. A billed request that succeeds gets an ordinary response with nothing in it about who paid.

**3. Look from the customer's side.** Sign in as a member of the test organization who has the Admin or Billing role, and open Linked platforms. Your app's spend for the month, shown against the cap, updates within about a minute. The month's cost and usage for your app refresh every few hours.

**4. Look from your side.** On your User profiles page, the request should be counted in **Requests** and **Tokens** while **Your spend** leaves it out. This page updates about once an hour, and a given request can take a few hours to show up, so it is the slower check.

**5. Publish.** Until the app is live, only people on its **Test users** list can link it. When the test passes, publish the app so that your customers can link.